A reader who wants to know which period a deal digest covers, where its data came from and when it was made finds all three at the bottom of the slide. The text reads "Deal Flow Digest · [Period] · Sources: S&P Global Capital IQ · Generated [Date]", with the period and date filled in, and it is small and medium gray. That template is the footer line specified by funding-digest, S&P Global's skill for one-slide PowerPoint summaries of recent funding rounds.